**Support reply: which system card covers my Claude Mythos model?**

Thanks for asking where Claude Mythos is documented. The answer depends on the version. Anthropic's detailed documentation of a Claude model is called a system card, and four of them mention Mythos.

If you mean a numbered Mythos model, look for a card whose title starts with Claude Fable, because Fable and Mythos models of the same version are documented together:

- Claude Mythos 5 is with Claude Fable 5: https://www.anthropic.com/claude-fable-5-mythos-5-system-card
- Claude Mythos 5.1 is with Claude Fable 5.1: https://www.anthropic.com/claude-fable-5-1-mythos-5-1-system-card
- Claude Mythos 5.2 is with Claude Fable 5.2: https://www.anthropic.com/document/claude-fable-5-2-mythos-5-2-system-card

If you mean Claude Mythos Preview, none of those three is the one to open. That model is the sole subject of the Claude Mythos Preview System Card: https://www.anthropic.com/claude-mythos-preview-system-card.

You mentioned editing the 5.1 link by hand to reach 5.2. Please copy the address above instead, because the 5.2 card has `/document/` after www.anthropic.com and the 5 and 5.1 cards do not. Four system cards use that longer path: Fable 5.2 and Mythos 5.2, Claude Haiku 5.5, Claude Sonnet 5.5, and Claude Opus 5.6 and Sonnet 5.6. Claude Opus 5.5 keeps the short form, https://www.anthropic.com/claude-opus-5-5-system-card.

You also asked whether Opus and Sonnet are ever paired the way Fable and Mythos are. They are at version 5.6, in the Claude Opus 5.6 and Sonnet 5.6 System Card (https://www.anthropic.com/document/claude-opus-5-6-sonnet-5-6-system-card). At versions 4.5, 4.6, 5 and 5.5, Opus and Sonnet each have a separate card.